**I'm new to administering Claude at my company and want to start handling members' spending caps programmatically. Who can use this, and what do I need to get going?**

Start by checking your account type: the spend limits features of the Claude Enterprise Admin API are available to Claude Enterprise organizations. Next, you need an Admin API key, and that key has to be created with the spend limits scopes. The person who creates it is your organization's Primary Owner, so if you don't hold that role, ask the Primary Owner to create an Admin API key with those scopes. The features that this setup covers include managing member spend limits and approving or denying requests for higher limits.